A car-wash chain's membership tool is getting a second environment. For the first, someone clicked through a web page to make the tunnel; this time the developer would like the install to produce it unattended.

MCP tunnels on Claude Platform (research preview) support both routes under programmatic access, and `TUNNEL_ID` selects between them. Left unset, it makes the setup component (the provisioning service in the Docker Compose file) create a tunnel. The federation rule that setup authenticates with is then created directly on the Claude Console's Workload identity page, `platform.claude.com/keys/workload-identity`.

```bash
export ANTHROPIC_FEDERATION_RULE_ID=fdrl_...
export ANTHROPIC_ORGANIZATION_ID=00000000-0000-0000-0000-000000000000
# ANTHROPIC_IDENTITY_TOKEN is also set; TUNNEL_ID is not
docker compose run --rm setup
```

Attaching to an existing tunnel works the other way: create it in the Console with **Set up programmatic access** turned on, then add `export TUNNEL_ID=tnl_...` before running setup.